Marta is migrating a web shop with Claude Code open in two terminals, one for the backend and one for the storefront. She keeps pasting to-do items from one window into the other so that both know what remains.

She can stop copying by giving both instances one shared task list. The environment variable `CLAUDE_CODE_TASK_LIST_ID` shares a task list across sessions: when multiple Claude Code instances are started with the same ID, they coordinate on that one list. In each terminal she runs the same two lines:

```bash
export CLAUDE_CODE_TASK_LIST_ID=shop-migration
claude
```

The value has to match in every instance that should take part. Sharing applies in sessions that have the Task tools, so Marta needs both of her sessions to have them.